Priya runs IT for a logistics firm, and every request to change who can use which Claude feature lands on her desk. Her colleague Tomás already handles onboarding, and she wants him to share this work. She also needs to know where the controls are.

On a Claude Enterprise plan, the feature is custom roles, which define the features that members can access. They are managed in Organization settings > Roles. Three kinds of people can manage them: Owners, Primary Owners, and members with a custom role whose Identity & Access permission is set to "Can manage." Tomás therefore doesn't have to become an Owner. Priya can give him a custom role with Identity & Access at "Can manage" and set his member role to "Custom," because custom roles only affect members with that role.